The `source` object on workspace limits in Claude's Rate Limits API records where a `value` comes from. It takes two forms: `{"type": "workspace"}` marks an override stored on the workspace, and `{"type": "organization"}` marks a value inherited from the organization. The workspace endpoint returns only overrides by default, so `source.type` then always reads `workspace`. Passing `include_inherited=true` brings inherited values into the response.